**Credit token rejection: the recovery on the Claude API**

Credit token rejection occurs when the Claude API rejects the credit token on a fallback credit retry. The application has a way to recover from it, which is to step down through simpler retries. One condition applies throughout the recovery: the retries should be carried out without running server tools twice. Claude Platform demonstrates the procedure in its example "Recovering from a rejected fallback credit retry."